When estimating token usage for a Claude Messages API request with the web search tool, leave out the excerpt, title and link in each citation. These values are counted neither as input tokens nor as output tokens. The exclusion covers three named fields of a `web_search_result_location` citation: `cited_text`, `title` and `url`. Web search usage itself is still charged in addition to token usage.